A graduate student asks why anyone would take a carefully structured results file and reduce it to a spreadsheet. The nested version seems to say more.

The flattening guide of the instrument-data-to-allotrope skill, in the Bio-Research plugin of Anthropic's knowledge-work-plugins repository, agrees that ASM, the nested JSON format, is "semantically rich but hierarchical." The hierarchy is the obstacle, because many systems need flat tables. The guide lists four such uses. The first is import into a LIMS (laboratory information management system), with Benchling, STARLIMS and LabWare as the named examples. The second is analysis in Excel or CSV. The third is loading data into a database, and the fourth is quick visual inspection. For any of these, the student would convert the ASM JSON to a 2D CSV table in which each measurement occupies one row.